# Why Claude Code needs scoping in a large repository

Claude Code runs in a codebase of any size, including a monorepo with many packages or a single repository with millions of lines. Its defaults, however, are tuned for smaller projects. As the code grows, those defaults can load the context window with instructions and file reads that have nothing to do with the current task. That spends tokens and lowers the quality of Claude's work. The remedy is to narrow Claude's view to the part of the code that the task touches.

CLAUDE.md files, the instruction files that Claude Code loads into context, show the problem clearly. One file at the repository root tends to fail in one of two ways. It may swell until it describes every subsystem, so that Claude pays context for rules it doesn't need, or it may stay so general that it helps with nothing. Per-directory files avoid both outcomes, because Claude loads the repository-wide rules plus only the conventions for the code being worked on.

A common layout has two levels. The root `CLAUDE.md` carries what applies everywhere, such as coding standards and commit conventions. Below it, a monorepo has one `CLAUDE.md` per package, and a large single tree has one per subsystem, such as `src/db/` or `src/api/`. These files are committed so that teammates inherit them, and the owner of a directory typically maintains its file.

Layered instruction files are one tool among several. The others are `claudeMdExcludes`, `Read` deny rules, code intelligence plugins, `worktree.sparsePaths`, `--add-dir` or `additionalDirectories`, per-directory skills, and plugins. Each is independent. They stack instead of replacing one another, so a team adopts the ones that suit its repository.